`/ip-legal:clearance` is a first-pass trademark skill in Anthropic's claude-for-legal repository that has Claude produce a flag, not a verdict, for each likelihood-of-confusion factor. Every flag says what cuts each way and where the uncertainty lies. The skill lists eight factors: similarity of marks (sight, sound and meaning considered together), similarity of goods or services, channels of trade, sophistication of consumers, strength of the prior mark found, intent, actual confusion, and likelihood of expansion, also called bridge-the-gap.